**Thread helper behavior while fallbacks persist**

Server-side fallback, enabled with `fallbacks` on the Claude API, affects how the SDK thread helper uses message threads (beta). The API stores no turn written by a fallback model, so each such turn forces the helper to send the full conversation in another create request. Continue requests come back only after the requested model produces a response. The helper won't switch models for you. To adopt the fallback model, start a new thread from the helper's params, set `model` to it, leave `fallbacks` out, and use parameters it accepts.